**Setup component: the two certificates it generates**

The setup component of MCP tunnels on Claude Platform (research preview) automatically produces certificates that meet the tunnel's requirements.

| Certificate | Key | Validity |
| --- | --- | --- |
| Certificate authority (CA) | ECDSA P-256 | 5 years |
| Server | RSA 4096-bit | 90 days |

The server certificate has a wildcard Subject Alternative Name (SAN). The detailed rules on extensions, key sizes and signatures need attention only from those who issue certificates through their own PKI.